**`AudioRawData::GetSampleRate()` and `GetChannelNum()`**

`GetSampleRate()` and `GetChannelNum()` report the format of the audio held in an `AudioRawData` object, the type that carries raw PCM audio in the Zoom Video SDK for Windows. Each returns an `unsigned int`. The value from `GetSampleRate()` is the sample rate, usually 32000. The value from `GetChannelNum()` identifies the channel layout, with 1 meaning mono and 2 meaning stereo.

```cpp
unsigned int sampleRate = data->GetSampleRate();
unsigned int channels = data->GetChannelNum();
```